**`invalid_token` and `401` responses in Claude Tag authorization server connections**

An `invalid_token` error in a `WWW-Authenticate: Bearer` challenge, sent with status `403`, tells Claude that the access token it got from your authorization server should be replaced. A `401` from one of your APIs does the same. In both cases Claude Tag drops the cached token, unless it was just issued, and exchanges a new one on the next request. A plain `403` with no such challenge leaves the cached token in place.